**Commenting on a PR versus acting in CI: which Claude integration fits**

A team that wants inline feedback from Claude on its GitHub pull requests, with nothing to build, should begin with the managed service called Code Review (Team and Enterprise plans). Once the need shifts from commenting to doing work in continuous integration, for example pushing commits in response to a comment or producing a daily report, the right tool is the do-it-yourself one. That means writing a workflow that runs the Claude Code GitHub Action, `anthropics/claude-code-action@v1`.